**Our lead wants tight token limits and the fastest model locked in before we write the first Claude prompt. Sensible?**

I'd reverse the order. Begin by engineering a prompt that does the job well with no constraints on the model or on the prompt itself. Once it works, bring in latency reduction strategies, such as a faster model, fewer prompt and output tokens, or streaming.

The trouble with optimizing early is that you may never find out what top performance looks like for your task. Say you're building a support-ticket classifier on the Claude API. If the first version is already squeezed for speed, you have no best-case result to compare against, so you can't tell what the speed cost you in quality.